A wedding-planning app reaches its venue-availability MCP server through a tunnel. The developer chose a 60-day certificate lifetime during provisioning, yet the certificate issued at the first renewal is valid for 90 days.

The lifetime is a per-command flag. The setup component of MCP tunnels on Claude Platform (research preview) accepts `--cert-duration` in both subcommands, and both default to `2160h`, which is 90 days. In `setup init` the flag sets the validity period of the server certificate; in `setup renew-cert` it sets the validity period of the new certificate. The renewal ran without the flag and used the default.

Passing the value at renewal gives the shorter lifetime:

```bash
docker compose run --rm setup renew-cert --output dir:/path --cert-duration 1440h
```

The flag concerns the server certificate. The CA that the setup component generates has 5-year validity.